The developer of a gardening advice bot wants to decide who triggers each web lookup: Claude itself, or code running in a sandbox. Comparing two releases of the bot, he suspects the answer changed when the search tool's version did.

The Claude API settles this with `allowed_callers`, a field on the tool. The value `"direct"` means Claude calls the tool itself. A value such as `"code_execution_20260120"` means the call comes from inside a code execution container. A tool may permit either one or both.

When the field is left out, the version decides. Web search and web fetch at `_20260209` default to the code execution caller only, whereas earlier versions such as `web_search_20250305` default to `["direct"]`. To get direct calls on the newer version, he states it:

```json
{"type": "web_search_20260209", "name": "web_search", "allowed_callers": ["direct"]}
```

This setting also disables the newer version's dynamic filtering.